A DevOps engineer has to run a meeting bot on a server with no screen and would rather start from working code. For headless Linux bots, the bot-authentication reference in the partner-built Zoom plugin for Claude points to the official sample:

```bash
git clone git@github.com:zoom/meetingsdk-headless-linux-sample.git
```

Settings go in `sample.config.toml`:

```toml
[credentials]
client_id = "YOUR_CLIENT_ID"
client_secret = "YOUR_CLIENT_SECRET"

[meeting]
join_url = "https://zoom.us/j/123456789?pwd=xxx"
# OR
meeting_id = 123456789
password = "abc123"

# Optional tokens
zak_token = "..."   # For authenticated joins
obf_token = "..."   # For external meetings
```

He identifies the meeting with either `join_url` or `meeting_id` plus `password`. The `zak_token` holds a Zoom Access Key token, which authenticates the bot as a Zoom user, and `obf_token` holds an On-Behalf-Of token, which ties it to a user present in the meeting. The sample runs with `docker compose up`.